An aquarium's signage tool shows a fallback caption whenever the Claude API turns a request down, and nobody has yet seen that caption appear. The Java developer needs a request that really reaches the API and is refused there.

A Messages request with no conversation in it does the job. In the Anthropic Java SDK, `JsonMissing.of()` forcibly omits a required parameter, so this builds without `messages`:

```java
import com.anthropic.core.JsonMissing;
import com.anthropic.models.messages.MessageCreateParams;
import com.anthropic.models.messages.Model;

MessageCreateParams params = MessageCreateParams.builder()
    .maxTokens(1024L)
    .model(Model.CLAUDE_OPUS_5_6)
    .messages(JsonMissing.of())
    .build();

client.messages().create(params);
```

The method used to send it matters. Through `create()`, the request gets an error back from the Claude API, which is the case the developer wants to trigger. Handing the same object to `createStreaming()` throws an exception over the omitted `messages`. The trick doesn't carry over to `model` or `maxTokens`, since both methods throw when either is left out.